**Saving a multi-block reply for later Claude API calls**

Later API calls in a tool conversation depend on context that Claude does not store, so the developer's Python code has to record Claude's reply in full. A reply in which Claude requests a function call is a multi-block message. It typically pairs a text block (the readable explanation) with a tool use block (the instructions for the call). To record both at once, add an entry with the role `assistant` to the `messages` list and set its content to `response.content`, where `response` is the result of `client.messages.create()`:

```python
messages.append({
    "role": "assistant",
    "content": response.content
})
```